Seventeen days was the length of a company-wide rollout at the cybersecurity firm Cyera, which followed a short pilot with leaders from across departments. Several efforts drove uptake, according to Anthropic's case study: 20 sessions dedicated to particular departments, twice-weekly office hours, a whole day of livestreamed demonstrations, and close work with the RevOps (revenue operations) and data teams. The tool that Cyera's AI team deployed this way was Claude Cowork.